**The signed BAA and HIPAA feature coverage on the Claude API**

The signed Business Associate Agreement (BAA) is the official source of truth for which Claude API features are covered under HIPAA readiness, whether the agreement is standard or custom. Before sending protected health information (PHI) through a feature, check the BAA together with these references:

- The HIPAA Implementation Guide at trust.anthropic.com/resources, which lists covered features and gives detailed configuration and compliance requirements.
- The feature eligibility table, which shows whether each listed feature is eligible for HIPAA readiness.
- The PHI handling guidelines, for features that restrict where PHI can appear.